**`file.filename()` has the same name in Java v3, so I assumed it was untouched. Wrong?**

Wrong, unfortunately. In v3 of the Anthropic Java SDK, `McpResourceFile.filename()` and `mimeType()`, `CredentialSource.detail()`, and `HttpRequest.body()` keep their names but return an `Optional`. In v2 each gave you the value itself, or `null` when there was none.

```java
// v2
String filename = file.filename();
if (filename != null) {}

// v3
Optional<String> filename = file.filename();
if (filename.isPresent()) {}
```

`RequestOptions` changes in two ways at once. Its getters return an `Optional` and also lose the `get` prefix, becoming `responseValidation()`, `timeout()`, `followRedirects()`, `fallbackState()`, and `openTelemetry()`. A v2 call such as `getFollowRedirects()` therefore needs both a rename and `Optional` handling.